# Briefing for the network team: Claude apps gateway on ECS Fargate

**Subject.** The Terraform module at `examples/gateway/aws/terraform` in `anthropics/claude-code` runs the Claude apps gateway as an ECS Fargate service with Amazon Bedrock upstream. It creates no network. The VPC and private subnets are passed in as variables.

**Inbound.** Clients arrive at an internal Application Load Balancer (ALB). Its security group allows port 443 from one range only, the value of the `corporate_cidr` variable. Reaching it from on-premises requires routing into the VPC that already exists, by Direct Connect or VPN. That plumbing belongs to the operator or the network team, and the module does not build it.

**Addressing.** The ALB is configured as follows:

```hcl
ip_address_type = "ipv4"
```

The reason is the Claude Code CLI. Its `/login` command runs a private-network check, and that check rejects the public-range AAAA records that a dual-stack internal ALB publishes.

**Outbound.** The ECS tasks run in the private subnets and have no public IP. All of their egress passes through the NAT gateway: calls to Bedrock, the identity provider (IdP), Secrets Manager, ECR and CloudWatch Logs.

**Optional private route to Bedrock.** Bedrock traffic can be kept off the public path with an interface VPC endpoint for `bedrock-runtime`. Once the endpoint exists, the upstream's `base_url` in the gateway config is pointed at it. Internet egress cannot be removed as a result, because the IdP still needs it.